After a fleet update, a support engineer notices that some tool records in his collector have no text. He suspects that his pipeline is stripping fields.

The app itself sends them that way. In Claude Desktop 20.24353.0 or later on third-party (3P), where `otlpContentCapture` adds content to the OpenTelemetry export, two kinds of record arrive without their text:

* The call with which Claude saves to a project's memory from the project's chat.
* The results of Claude's tools that read other chats and sessions, if you don't capture model responses.

Model responses are captured by the `assistantResponses` category, and by default also by `userPrompts`. An empty record doesn't mean that the text is absent from the collector, because the same text can still arrive in other events.